**Two itineraries in one conversation**

A travel agent opens Hana's trip-planner MCP App in Claude for a Lisbon itinerary, then opens it again further down for Kyoto. Hana, the developer, had assumed that one "add a stop" request would update whatever planner was on screen.

Each rendered instance of the app's UI is a view, and a single Claude conversation can hold two views of the same app. The action is an app tool, registered in the view's script so that Claude can change what the view shows. Each call that Claude makes reaches only one of the views.

Hana therefore writes `add_stop` to change only the state of the view that it runs in, and she describes it as adding a stop to the itinerary open in this view. App tools aren't available in every organization or conversation.